**Finding guidance for two different kinds of link to Claude**

The IT administrator at an architecture firm has two requests on his desk. One project lead wants a ready-made way to hook Claude up to her tools, and a developer asks whether the firm can set up a link of its own. He needs to know where to read about each.

Both requests concern Connectors, the feature for connecting Claude to the tools and data sources a team already uses. The Claude Help Center at support.claude.com covers two kinds in its Connectors collection of 17 articles. Pre-Built Connectors, with 8 articles, is where he should look for the project lead's question. Custom Connectors, with 1 article, is the group for the developer's question. A third group, General, holds 8 articles of guidance on connectors overall.